**Availability of the Connectors API**

The Connectors API is a beta part of the Claude API that includes Set Connector Request Block, the endpoint for blocking one directory connector for an organization. It is available to Claude Enterprise organizations only. Two groups are explicitly excluded: Claude Platform (Claude Console) organizations, and organizations with HIPAA readiness enabled. Requests to Set Connector Request Block must carry the beta header `anthropic-beta: ce-connectors-2026-09-16`.